**Pane scroll actions in Claude Code**

Six actions in Claude Code's `Pane` keybinding context move through a pane drawn by a mod while that pane has keyboard focus. `pane:scrollUp` (Up) and `pane:scrollDown` (Down) scroll the pane when it has more rows than it can show. `pane:pageUp` (PageUp) and `pane:pageDown` (PageDown) move it a page at a time. `pane:top` (Home) jumps to the top of the pane, and `pane:bottom` (End) jumps to the bottom. The keys in parentheses are the defaults, and each can be changed in a `Pane` block of `~/.claude/keybindings.json`.